An operations manager at a mid-sized lender wants software that can answer customer questions while sticking closely to the written steps that her staff already follow. She asks a colleague whether any vendor builds specifically for that.

One such vendor is Gradient Labs, a small Europe-based company in the financial services industry. According to Anthropic's customer case study, Gradient Labs uses the Claude Platform and is building an AI-powered customer support platform for financial institutions. The platform follows standard operating procedures (SOPs), the step-by-step processes that support work runs on, "with the precision and reliability required in highly regulated environments." Claude powers the majority of the platform, which includes understanding customer queries in context and working out the next step of an SOP.